# How to validate a zipped plugin marketplace with the Claude API

A plugin marketplace is a directory whose `marketplace.json` declares a set of plugins. The Validate Plugin Marketplace Archive endpoint (`POST /v1/organizations/plugin_marketplaces/validate_archive`) checks whether such a directory would synchronize into claude.ai, and it neither connects nor stores the marketplace. It belongs to the Plugins API, which only Claude Enterprise organizations can use. Claude Platform (Claude Console) organizations and organizations with HIPAA readiness enabled have no access.

**1. Get a key.** You need an Admin API key with the `read:plugins` or `write:plugins` scope.

**2. Zip the directory.** The `.zip` must be DEFLATE- or STORE-compressed and at most 32 MB.

**3. Upload it.** The body is `multipart/form-data`, and the zip travels as a file in a form field called `archive`. This call puts the key in an `Authorization: Bearer` header and sets `anthropic-version` to `2026-10-21`:

```bash
curl https://api.anthropic.com/v1/organizations/plugin_marketplaces/validate_archive \
    -H 'Content-Type: multipart/form-data' \
    -H 'anthropic-version: 2026-10-21' \
    -H "Authorization: Bearer $ANTHROPIC_API_KEY" \
    -F 'archive=@/path/to/archive'
```

**4. Read the report.** A 200 response carries a JSON object with nine fields: `commit_sha`, `manifest_error`, `manifest_error_code`, `plugin_errors`, `plugin_warnings`, `ref`, `total_plugin_count`, `type` and `valid`. The `type` is always `"plugin_marketplace_validation_report"`.

**5. Check `valid`, not just the status.** HTTP 200 tells you that a report came back. That report can still say `"valid": false`, for instance when the archive cannot be read as a marketplace. The value is true only when `marketplace.json` is well-formed and no plugin would be skipped.

Save the response if you want it later, because the report is not stored and cannot be retrieved afterwards.